**Our model IDs are custom names with no "opus" or "sonnet" in them. How do I tell Claude Desktop which model should scan skills?**

Use `anthropicFamilyTier`. For skill scanning, the check for malicious skills and uploaded plugins, Claude Desktop on third-party (3P) prefers Opus, then Sonnet, then Haiku, then another model. If your model IDs don't contain "opus", "sonnet", or "haiku", set `anthropicFamilyTier` to one of those three values on the `inferenceModels` entry that should run scans.

The setting has an effect beyond scanning: `anthropicFamilyTier` also makes that model stand in for its tier in tasks and Code sessions, so choose the entry with both uses in mind.